**Q: Just checking: the Zoom Linux transcription bot should wait for SDK authentication to succeed before joining, rather than joining straight after `SDKAuth`?**

Correct, that is how the "Transcription Bot (Linux)" guide in the partner-built Zoom plugin for Claude orders it. The join happens inside the `onAuthenticationReturn` callback, and only when the result is `AUTHRET_SUCCESS`:

```cpp
void onAuthenticationReturn(AuthResult ret) override {
    if (ret == AUTHRET_SUCCESS) {
        JoinParam join_param;
        join_param.userType = SDK_UT_WITHOUT_LOGIN;

        auto& params = join_param.param.withoutloginuserJoin;
        params.meetingNumber = 1234567890;
        params.userName = "Transcription Bot";
        params.psw = meeting_password;
        params.isVideoOff = true;
        params.isAudioOff = false;
        params.app_privilege_token = obf_token;

        meeting_service->Join(join_param);
    }
}
```

The `JoinParam` uses the user type `SDK_UT_WITHOUT_LOGIN`, so the meeting number, display name and password go into `param.withoutloginuserJoin`. The call `meeting_service->Join(join_param)` then performs the join.